Corrected summaries alone are only half of what Claude needs in order to learn your preferred way of summarizing legal text. The other half is the set of original documents those summaries describe, for instance each contract stored next to its fixed summary. That pairing makes up the curated dataset for fine-tuning, the process of training Claude on your own examples. Amazon Bedrock is the one platform that currently supports this process.